Deciding whether members may use a feature such as bypass permissions mode is up to each Claude Enterprise organization, including after it applies the HIPAA configuration, the setting that brings Claude Code (local mode) and Cowork (local mode) under its Business Associate Agreement (BAA) with Anthropic. Anthropic's rating of a feature answers a different question, namely whether the BAA applies. That is the whole content of the label Covered, which leaves the choice to allow the feature with the organization.